A developer at a recipe-app company keeps the S3 bucket for her Claude workspace in a region other than `us-east-2`. Wanting to see who has been assuming the IAM roles that give access to it, she opens AWS CloudTrail in the bucket's own region.

She needs to switch regions. For an Amazon S3 bucket used with Enterprise Frontier Safeguards (EFS), in beta on Claude Platform, the place to check is **Event history** in AWS CloudTrail in `us-east-2`. That region holds even when the bucket is located somewhere else.

Once she is in `us-east-2`, she looks at the `AssumeRole` calls into the IAM roles that her EFS setup created. All of them should come from the Anthropic AWS account that her setup file named, which is `804820989669` in the Claude Console's setup files. A different caller is a reason to contact her Anthropic account team.